The verifiers of Verifiable React, the todo sample in anthropics/cwc-workshops, live in `src/verify/verifiers/`. They are pluggable and independent of components. Each inspects a mounted unit (a registered component or feature) and returns structured `Check`s. There are four:

| verifier | checks |
|---|---|
| `schema` | props match the Zod schema |
| `invariants` | the unit's declared predicates hold |
| `dom-contract` | `data-verify-*` attributes are present and self-identifying |
| `a11y` | buttons named, inputs labeled, images have alt |